The Claude apps gateway gained a startup check in Claude Code 2.1.281. It refuses to start when an entry under `managedMcpServers` has an `envHelper` path that begins with either of these prefixes:

```text
\??\
/??/
```

The reason given in the changelog is that current Claude Desktop refuses to run a path in this form. A gateway configuration containing such a path therefore stops the gateway from starting.